`model` and `maxTokens` on a Messages request are outside the reach of `JsonMissing.of()`, the value that the Anthropic Java SDK uses to forcibly omit a required parameter. Omit either one, and the call throws an exception. This holds for the non-streaming method `create()` and for the streaming method `createStreaming()` alike, so switching methods doesn't get around it. Give both parameters real values on the `MessageCreateParams` builder:

```java
MessageCreateParams params = MessageCreateParams.builder()
    .model(Model.CLAUDE_OPUS_5_6)   // cannot be omitted
    .maxTokens(1024L)               // cannot be omitted
    .addUserMessage("Hello, Claude")
    .build();
```